Users of a wine-pairing assistant on Claude Sonnet 5.5 chat happily all evening, but anyone still talking past midnight gets a failed request. The app writes today's date into its system prompt on every call, so the prompt changes when the day does.

Claude Sonnet 5.5 has preserved thinking: each `thinking` block carries a `signature` recording the top-level `system` prompt, the set of `tools` and every message before it. When the app replays the transcript, the Claude API recomputes that record and requires a match. After midnight the older blocks no longer match, and when the API enforces the check, its default response is a 400 error. Silently dropping the blocks happens only if the developer opts in.

A system prompt re-rendered with per-request content is an accidental edit. The fix is to remove it, so that the prompt stays as first sent for the whole conversation.